Three colleagues at a game studio want to try Anthropic's model for long technical jobs. One chooses models from a menu, one works in Claude Code, and one writes programs that call Claude directly. Each asks how to turn it on.

Claude Fable 5.2 has a route for each of them. The first picks it in the model selector. The second needs Claude Code 2.1.321 or later, so he should update an older version first, and then runs:

```
/model fable
```

The third passes the model ID, the string that names the model in a request such as a Messages API call:

```
claude-fable-5-2
```

The two forms differ: the Claude Code command uses the short word `fable`, while the API call takes the full ID `claude-fable-5-2`.